**Revoking a CA on an MCP tunnel**

Requests start failing immediately on every install that depends on a certificate authority (CA) once that CA is revoked, and they recover only when an Owner re-adds it or it gets replaced. For that reason, an Owner and the person running the tunnel stack should pick an unused certificate together. The need arises because a Claude Enterprise MCP tunnel holds two at most. Owners see **Limit of 2 certificates reached** in claude.ai, and setup reports a 400 with `maximum of 2 non-archived certificates`.